The chatbot behind a museum's visitor guide uses `claude-sonnet-5-6` through a third-party client library. After a 400 saying a thinking block "is bound to a different conversation," the developer added the beta header that the message requested. The next error still ends with this sentence:

```text
That setting requires the `thinking-binding-controls-2026-08-01` value in the `anthropic-beta` header.
```

The Claude API adds that sentence to this preserved thinking error when the request had no beta header. "That setting" is `thinking.block_binding.prefix_mismatch_behavior`, which can be set to `"drop_block"` to drop thinking blocks whose preceding content changed.

Seeing the sentence after adding the header means the header never reached the API. A proxy or library might have removed it, so compare what the library sends with what the code passed in. With an SDK, call the beta Messages method and pass the beta.